For a ferry operator's PHP journey planner, a developer runs the timetable tool himself and adds the output to the conversation at the bottom of every loop pass. That includes the pass where Claude gives its final answer and asks for no tool, so there is nothing to add.

With the PHP SDK's tool runner (beta), that last pass must leave things alone. `pushMessages()` marks the runner's state as mutated, whereas a turn without a tool call should keep the state untouched so that the loop exits. Collect the hand-built `tool_result` arrays in a list that starts empty on each turn, and push only when it holds something:

```php
foreach ($runner as $message) {
    $toolResults = [];
    // ... add one tool_result array per tool call in $message->content

    if ($toolResults !== []) {
        $runner->pushMessages(
            ['role' => 'assistant', 'content' => $message->content],
            ['role' => 'user', 'content' => $toolResults],
        );
    }
    // No tool call: state is untouched and the loop exits.
}
```